**Q: Our firm has a house style for court filings and client deliverables. How do I get Claude's legal drafts to follow it?**

For court filings or client deliverables, do one of two things: specify to Claude the level of formality you need, or provide template documents from your law firm. Stating the formality level tells Claude what register the deliverable calls for, and a firm template shows it the format you use. Some direction matters, because without it Claude's output may default to more casual formatting. Formatting is separate from accuracy, so before anything based on discovery is filed or sent to a client, check the cited document numbers against the discovery index, the dates against the case timeline and the quotes for accuracy.